`claude plugin marketplace add` registers a hosted plugin marketplace in Claude Code. For a marketplace in a GitHub repository, teammates run this in their shell:

```bash
claude plugin marketplace add <owner>/<repo>
```

The same command also accepts the repository URL. After the marketplace is added, they install a plugin from it by name. The install id has the form `<entry-name>@<marketplace>`, where the entry name is the plugin's `name` in `marketplace.json`.